# Tracing the `messages` list through two questions

A Claude API agent keeps its conversation in the `messages` list. This passage follows that list in Anthropic's Python inventory example, which calls `claude-opus-5-6` with adaptive thinking and shows illustrative output. In the code, `send()` calls `client.messages.create` with the list and a `get_record` tool, and `RECORDS` is a dictionary of made-up records.

```python
def ask(question: str) -> None:
    messages.append({"role": "user", "content": question})
    while True:
        response = send()
        messages.append({"role": "assistant", "content": response.content})
        if response.stop_reason != "tool_use":
            break
        results = [
            {
                "type": "tool_result",
                "tool_use_id": block.id,
                "content": RECORDS.get(str(block.input["id"]), "Not found"),
            }
            for block in response.content
            if block.type == "tool_use"
        ]
        messages.append({"role": "user", "content": results})


ask("Will product MUG-7 sell out before a reorder lands?")
ask("How about MUG-9? Can both share one order?")
```

The list grows as follows:

| Position | Role | Content |
|---|---|---|
| 1 | user | MUG-7 question |
| 2 | assistant | thinking, text, call for MUG-7 |
| 3 | user | MUG-7 result |
| 4 | assistant | thinking, text, call for SUP-2 |
| 5 | user | SUP-2 result |
| 6 | assistant | thinking, answer |
| 7 | user | MUG-9 question |
| 8 | assistant | call for MUG-9 |
| 9 | user | MUG-9 result |
| 10 | assistant | thinking, answer |

Position 6 exists because the append happens ahead of the `stop_reason` test. Any value other than `"tool_use"` ends the loop, but the response has been stored by then.

Positions 3, 5 and 9 are user messages made of `tool_result` blocks. Each block points to its call through `tool_use_id`, and all results for one response travel together.

The second `ask()` reuses the function and the list untouched. Since position 5 already states SUP-2's 200-unit minimum order, no second supplier lookup appears after position 7.